**`useZoom()` and `ZoomSDKProvider`**

`useZoom()` is a hook in the Zoom Meeting SDK for React Native, and any component that calls it must be wrapped in `ZoomSDKProvider`. The troubleshooting guide in the Zoom plugin for Claude, kept in Anthropic's knowledge-work-plugins repository, files this under "Provider/hook misuse". It is the only check in that entry: "Ensure components calling `useZoom()` are wrapped in `ZoomSDKProvider`."